A yoga studio owner keeps her client list in GoHighLevel and wants to send a monthly update without guessing how it will look or whether anyone reads it. Email Marketing for GoHighLevel, a MakeBox plugin listed in the Claude marketplace on claude.com, covers that sequence. With it she can write a newsletter or campaign email and see it as it looks in the inbox. The email is then saved as a draft in GoHighLevel, and it is scheduled after she says yes. Once the campaign has gone out, she can see how many people opened it, clicked, unsubscribed or were not reached. The listing page has an "Add to Claude" button for adding the plugin.